**Org-wide installation of Claude Tag on Enterprise Grid**

An org-wide installation of Claude Tag on Slack Enterprise Grid can include a workspace that also has its own installation of the app. When the Grid is connected to Claude, uninstalling the workspace's own copy leaves Claude working there, and the workspace's Claude data might not be deleted. To have the data deleted, ask a Slack Org Owner or Org Admin to remove the workspace from the org-wide installation before you uninstall. To keep the data, leave the workspace's own installation in place.